# Timeline: User Profiles, External Keys and webhooks in the Anthropic TypeScript SDK

Support for user profiles, External Keys and organization webhooks grew together in the Anthropic TypeScript SDK over four weeks in 2026.

**2026-10-20.** Two versions shipped on this date. Version 0.136.0 made User Profiles generally available, and 0.137.0 added organization webhook endpoints and user profile enforcement events.

**2026-10-21.** User profiles gained enforcement status, enforcement actions and a filter in version 1.1.0.

**2026-11-02.** With 1.4.0, both External Keys and Workspaces received a `user_profile_id` field.

**2026-11-05.** Error codes for External Key validation failures appeared in 1.6.0. The release also added an error code for ramp limit errors and support for signing organization members out everywhere.

**2026-11-09.** Version 1.7.0 introduced the `user_profile.program_status_updated` webhook event and accepted it on organization webhook endpoints.

**2026-11-17.** Webhook events for external key failure and for external key recovery came in 1.10.0. Billing was the other theme of that release: it added the `user_profile_billing_not_authorized` error code, the `contract_spend_limit_reached` error code on messages, error codes for linked billing refusals, and beta support for the `billing_policy` request parameter.

Read by need, the sequence gives three thresholds for webhooks. Enforcement events on user profiles start at 0.137.0, the program status event starts at 1.7.0, and external key failure and recovery events start at 1.10.0. Validation failures for External Keys are covered separately by the error codes from 1.6.0.